The web fetch pause is a gap in a streamed Claude Messages API response that lasts while the web fetch tool retrieves content. It is a normal part of the stream. The gap begins after the `input_json_delta` event that streams the fetch URL, and it ends when the `content_block_start` event holding the `web_fetch_tool_result` block arrives. Streaming clients that enable `web_fetch` should expect it.